A video captioning service has two OAuth apps in the Claude Console: one powering the Claude login on its website and a separate one for Linked billing. The developer wants newcomers to register while adding the connector and must decide which app to use, or whether to make a third.

For sign-up with Claude from a connector (beta), take the first case that fits. If the product already supports signing in with Claude, open that existing app, even when a separate app exists for Linked billing. The captioning service therefore picks the app behind its website login. Reuse matters because each app gives a person a different `sub` identifier. Only a product that doesn't yet support signing in with Claude creates a new app, and that app is a confidential client.